Automatic prompt caching on the Claude API amortizes a request's prefix only within a single conversation. In the Claude Cookbook's cost-optimization example (August 9, 2026), a claims agent kept a long manual in its system prompt, and each new claim started a new conversation that wrote the manual to the cache again on its first turn. Adding an explicit breakpoint on the system block let later claims read the shared prefix instead. The two forms in the Python SDK:

```python
# automatic: top-level request parameter
cache_control={"type": "ephemeral"}

# explicit: on the system block
system=[{"type": "text", "text": SYSTEM_PROMPT,
         "cache_control": {"type": "ephemeral"}}]
```